# How to build the Design canvas for a differentiated lesson

These are the steps that the `k12-lesson-differentiation` skill, in Anthropic's k12-teacher-skills repository, gives Claude for setting up a Design canvas, the workspace that holds a lesson's printable pages. An artboard is one printed page on that canvas.

1. **Create the canvas.** Make it from the Design type, supplying only the lesson title; the artboards come later. If no document became Design pages, skip the canvas.
2. **Follow the reply.** It returns the canvas link and the Design type's own instructions, which from then on govern how to write the canvas's data and format each artboard. Reading and writing that data may need a second tool, which should be loaded before concluding that writing is impossible.
3. **Fall back if blocked.** When the canvas cannot be created or written to, make every document a Word file with `rendering/docx.md` and do not mention a canvas.
4. **Settle the design system.** Use one if it is marked as the default or the teacher names it. Otherwise, do not ask.
5. **Write the settings first.** They consist of the complete ordered list of artboards, the canvas pages (one per document, named for it), and the page on which the canvas opens, which is the first document's page.
6. **Write the artboards.** Send one batch per document, each on its own document's canvas page.

Canvas pages get plain names such as "Teacher plan" or "Group A worksheet". Because a document's artboards all stay on its page, exporting that page's artboards yields exactly that document.

Each artboard is a fixed US-Letter page of 816 × 1056, one for each sheet of paper, arranged left to right in reading order. Names combine document and page number, as in `worksheet_group_a-p1`, and the plain name serves as the title. Worksheets are never tall or flowing pages.